onboarding-contractors is a component of the Wingspan plugin for Claude that does three things: it adds contractors to Wingspan, assigns them to an existing engagement, and sends their invites. Requests that it is meant for include "add these contractors", "onboard these people" and "invite [name] to Wingspan".